When no provider's driver fits and you want Claude's browser use tool to act through your own browser automation code, you write a class whose methods carry out each action. Methods named `navigate`, `screenshot`, and `left_click`, for instance, delegate to a backend you build on a library like Playwright. In both Anthropic SDKs that offer the beta browser toolset, the class to extend is `BetaAbstractBrowserToolset20260801`.

```typescript
import { BetaAbstractBrowserToolset20260801 } from "@anthropic-ai/sdk/helpers/beta/toolsets";
```

```python
from anthropic.tools.browser import BetaAbstractBrowserToolset20260801
```